**I'm setting up a timed Zoom Team Chat alert that posts as a user rather than a bot. My plan is to have cron fire, refresh the user's token, and only then post to the channel. Have I got the order right?**

Yes, that matches the sequence in the team-chat skill of the Zoom plugin, a partner-built Claude plugin kept in Anthropic's knowledge-work-plugins repository on GitHub. For an alert sent as a user through the Zoom Team Chat API, the skill's scheduled alerts example has the cron job trigger first, refresh the user token second, and send a message to a channel last. The token refresh therefore sits between the scheduled trigger and the send. This order is specific to the as-user approach; the same example gives a separate flow for alerts sent as a bot through the Chatbot API.